# How to create and check an environment on Google Cloud (Anthropic managed)

These steps use curl and the beta Create Environment endpoint to make a cloud environment, a named configuration of network access and installed packages.

**1. Set two variables.** Put your project in `ANTHROPIC_GOOGLE_CLOUD_PROJECT` and your workspace ID in `ANTHROPIC_GOOGLE_CLOUD_WORKSPACE_ID`. On this platform both values belong in the URL path, which ends in `/invoke/v1/environments`.

**2. Authenticate with gcloud.** The `Authorization` header carries a bearer token printed by `gcloud auth application-default print-access-token`.

**3. Add the version and beta headers.** Send `anthropic-version: 2026-10-21` and `anthropic-beta: managed-agents-2026-04-01`. The example calls for the Claude API and Claude Platform on AWS send these same two values.

**4. Post the request.**

```bash
curl https://claude.googleapis.com/v1/projects/$ANTHROPIC_GOOGLE_CLOUD_PROJECT/locations/global/workspaces/$ANTHROPIC_GOOGLE_CLOUD_WORKSPACE_ID/invoke/v1/environments \
    -H 'Content-Type: application/json' \
    -H 'anthropic-version: 2026-10-21' \
    -H 'anthropic-beta: managed-agents-2026-04-01' \
    -H "Authorization: Bearer $(gcloud auth application-default print-access-token)" \
    -d '{
          "name": "python-data-analysis",
          "config": {
            "type": "cloud",
            "networking": {
              "type": "limited",
              "allow_package_managers": true,
              "allowed_hosts": ["api.example.com"]
            },
            "packages": {"pip": ["pandas", "numpy"]}
          },
          "description": "Python environment with data-analysis packages."
        }'
```

**5. Check `config.networking` in the result.** This body uses `limited` networking and says nothing about `allow_mcp_servers`, so the returned environment shows it as `false`, the default. Set it to `true` in the request if the environment should permit outbound access to MCP server endpoints configured on the agent, beyond the domains in `allowed_hosts`.

**6. Check `config.packages`.** The endpoint's sample response for this body has `"type": "packages"` and lists `apt`, `cargo`, `gem`, `go`, `npm` and `pip`. Only `pip` has entries, `pandas` and `numpy`. An empty array there marks a package manager that the request did not specify.